**How the API validates `clear_at`**

`clear_at` controls when a mid-conversation system message stops rendering in the Claude Messages API, and it is in beta behind `mid-conversation-system-clear-at-2026-08-21`. Two checks apply. The message's role must be `"system"`, and the value must be `'next_user_message'` or `'never'`. Failing either check returns its own validation error:

```text
messages.3.clear_at: clear_at is only permitted on role 'system' messages
messages.3.clear_at: Input should be 'next_user_message' or 'never'
```

`"never"` is the default, and `"next_user_message"` makes the message turn-scoped.